**Where prompt caching applies: single turn and multi-turn**

Prompt caching in the Claude API stores context from a prompt for reuse, and it works in two settings. In single-turn use, each request is a standalone call, such as one question about a large document. In multi-turn use, caching operates across a conversation made of several exchanges. The Claude Cookbook tutorial published August 14, 2024 demonstrated both: first a single-turn example with a book, then a multi-turn conversation.